**Finding the directory that still holds a departed user**

A university IT team runs several directories, one for each school. Chen deleted a former researcher from one of them, learned that the person's Claude memberships were kept because of another directory, and started emailing each school's administrator to ask who still lists the account.

The emails are unnecessary, because the Compliance API names the holders. On a `scim_user_deleted` activity from `GET /v1/compliance/activities`, the array `retained_by_idp_connection_ids` contains the identity provider connections whose SCIM directories (the provisioning directories) still list the user. The IDs look like "idpc_01Ab...".

```json
{
  "type": "scim_user_deleted",
  "retained_by_another_directory": true,
  "retained_by_idp_connection_ids": ["idpc_01Ab..."]
}
```

This excerpt shows the only case with entries. The array is empty or absent unless `retained_by_another_directory` is `true`, so Chen checks that flag first.